**Do first-issue and renewed MCP tunnel certificates get different default lifetimes?**

They get the same one. Both subcommands of the setup component for MCP tunnels on Claude Platform (research preview) have a `--cert-duration` flag, and both default to `2160h`, which is 90 days. In `setup init`, the flag sets the validity period of the server certificate generated during provisioning. In `setup renew-cert`, it sets the validity period of the newly issued certificate. For a 60-day lifetime throughout, pass the flag to each command:

```bash
docker compose run --rm setup init --cert-duration=1440h
docker compose run --rm setup renew-cert --cert-duration=1440h
```

The other required settings, such as the API URL for `init` and the output destination outside a Kubernetes pod, still apply.